**One answer for two messages, and commands that move to the background**

Two quick messages can receive a single reply in Claude Code, because the turn restarts when the second arrives before Claude has begun to think or reply. A long shell command can also shift to the background when a message comes in, which lets Claude see it earlier; that part was changed for Bedrock, Vertex, Foundry and telemetry-off setups. Both behaviors came from the changes to mid-turn messages in release 2.1.359, dated January 5, 2027.